**Checking whether connected tools get used**

An IT administrator at a logistics company spent a week setting up integrations for the staff who use Claude. His manager now asks which of those integrations people use, and wants an answer for each one separately.

Get Connector Usage, part of the Claude API's organization Analytics API, gives that breakdown:

```
GET /v1/organizations/analytics/connectors
```

The endpoint returns per-connector usage for a given day. It fits the manager's question because usage is reported connector by connector, whereas `GET /v1/organizations/analytics/users` reports activity per user. The endpoint uses cursor-based pagination, in which results are delivered in pages and a cursor points to the next one, so the administrator keeps requesting pages until none remain. A single request describes one day, and he repeats it for each date that he wants in his report.